An auction-monitoring service points Claude at a results page holding years of sold lots. The developer assumed that the API would trim an oversized page dump, and his handler returned everything.

The API does no such trimming. In the browser use tool (`browser_toolset_20260801`), input bounds and output conventions are stated to Claude but not enforced, so the executor (his code that runs each call in the browser) must apply them.

For `read_page`, which returns the accessibility tree as text, the convention has two parts: cap the output at 50,000 characters, and say so in the returned text. A closing line such as "Output capped at 50,000 characters" does the job. That notice is the signal for a supported model such as `claude-sonnet-5-6` to narrow the next read, either with a smaller `depth` or with a `ref` that scopes it to one element's subtree.